**How do I forecast Claude Code spend before giving it to the whole engineering org?**

*We have a lot of developers and finance wants an estimate first. I'd rather not guess from somebody else's averages.*

Measure it on your own people. Give Claude Code to a small pilot group first, and use its cost-tracking tools to record what they consume. One such tool is the `/usage` command, which a developer types at the Claude Code prompt to see the token usage of the current session. What the pilot group uses becomes your baseline, and you roll out more widely once you have it.

A pilot is worth doing because per-developer cost in Claude Code varies widely with model selection, codebase size, and usage patterns like automation or multiple instances.